**It's late, the new tunnel client won't come up, and traffic still flows through the old one. Can I leave this half-done connect token switch until morning? Docker Compose, Claude Enterprise MCP tunnel.**

Do some cleanup before you go. When the second tunnel client fails, the old one does keep serving. The risk is a restart: the tunnel client reads its connect token at startup, so a restarted old client picks up whatever is stored in `data/connect-token`, and the switch has already replaced that file with the new token.

In the shell that you used for the switch, read the failed client's logs and remove it. Then, since you can't correct the cause immediately, store the old token from your secrets manager in `data/connect-token` again.